Four bandmates plan a tour in a group chat with a Claude-powered bot. The drummer and the singer post within a second of each other, two workers handle the messages in parallel, and one receives a 400 with `error_code` `thread_continue_in_flight`.

The bot uses message threads, a Messages API beta (header `message-threads-2026-08-12` on every request). Each continue request sends only new messages and names the prior response in `previous_message_id`. A response `id` can be continued once, and another request is currently continuing this one.

The rejected worker has two options. It can wait for the other request to finish and then send the singer's message as a continue from the `id` of that request's response. When streaming, it should wait for `message_stop` first. Alternatively, it can replay the full conversation from its own copy with `"thread": {"type": "create"}`.